# Troubleshooting: a 400 error from the `thinking` field in the Claude Messages API

**Symptom:** A `messages/create` request that sets `thinking` returns a 400 error. Check these causes in turn.

**The model accepts neither `"disabled"` nor `"enabled"`.** Ten models reject both values: Claude Fable 5.2, Fable 5.1, Fable 5, Mythos 5.2, Mythos 5.1, Mythos 5, Opus 5.6, Opus 5.5, Sonnet 5.6 and Sonnet 5.5. Remove the field, and these models use adaptive thinking, where Claude determines whether and how much to think.

**Effort is too high for `"disabled"`.** Claude Haiku 5.5 and Claude Opus 5 let you turn thinking off only when `output_config.effort` is `low`, `medium` or `high`. This combination fails on both:

```json
{"thinking": {"type": "disabled"}, "output_config": {"effort": "max"}}
```

The same happens at `xhigh`. Both models think adaptively by default and reject `"enabled"` as well.

**`"between_tools"` went to the wrong model.** This type, which turns off up-front thinking but returns progress updates with text, works on Claude Sonnet 5.5 alone. Even there it fails at `xhigh` or `max` effort.

**`display` is paired with a type that takes no other fields.** The `display` field chooses the text in thinking blocks. Sent beside `"disabled"` or `"between_tools"`, it triggers the error, so delete it.

**How to confirm support:** Read `capabilities.thinking.types` for the model from the Models API, and look at each key by itself. A type listed as supported can still be refused for another reason, and the effort limit above is one such case.

**Not an error:** A response with no thinking block. When Claude skips thinking, no block appears under any `display` value.